Two weeks into a pilot, Hana, an operations manager at a logistics firm, checks what Claude has cost in Slack. The dispatch team has used it every day, yet every channel reads $0.00, and she suspects the reporting is broken.

The zeros have an explanation. The Claude Tag usage page at `claude.ai/admin-settings/usage/claude-tag` shows spend broken down by channel, but it leaves out usage that a promotional credit covers, and such usage appears as $0.00. Because a credit is paying for Hana's pilot, the breakdown can't tell her how heavily each channel is using Claude Tag. For a figure that includes the covered usage, she should go to `claude.ai/analytics/claude-tag` and read the **List price** column of the **Spend by channel** table, which gives each channel's list-price spend for the current month.